**Suppose Claude thinks of an extra hint while laying out a worksheet in the differentiation skill. Can it just add it to the page?**

Not directly. The `k12-lesson-differentiation` skill (anthropics/k12-teacher-skills) says nothing students read or use belongs on a page unless it is in `differentiation.json`, the file that holds the lesson's content, with decoration as the exception. Anything Claude added while designing has to go into `differentiation.json` and the teacher plan first. Two related checks keep the materials aligned: everything a worksheet uses should be named in the plan, and a number line that the plan talks about must be visible, either in the Claude Doc or on the canvas page called "Teacher figures".